Seeing what changed between two versions of Confluence content is work for the client: retrieve one version, retrieve the other, and compute the difference between their bodies locally. With pages, that is two requests to `GET /api/v2/pages/{id}/versions/{versionNumber}`, which includes the body in its response. The confluence-api skill in Anthropic's claude-tag-plugins repository gives the reason plainly, stating that no diff endpoint exists in the Confluence Cloud REST API.